A support chat might log twenty assistant replies without any reasoning and then need thinking for a harder question. The old replies contain no thinking blocks, whether because of the model that wrote them or the setting in use. The Claude API treats such assistant messages as valid, and the history can go into the new request, provided the request uses adaptive thinking.